**Decision guide: does the Website SEO Audit plugin fit the request?**

The questions below can be answered from the Claude marketplace listing for Website SEO Audit, found at claude.com/marketplace/plugins/website-seo-audit.

*Does the request match the plugin's stated uses?* The plugin includes an item called `website-seo-audit`, and its description names the situations it is meant for. A person may ask what is wrong with their site's SEO (search engine optimization), why the site doesn't show up or rank on Google, or how to improve it. A shop owner who asks Claude, "Why doesn't my site rank on Google?" is raising one of those cases.

*Is the output the kind that is wanted?* The `website-seo-audit` item returns an SEO audit of the website, along with new titles and meta descriptions (the short summary text attached to a page) that are meant to be pasted in.

*Who built it?* Pagespool is the maker. The plugin carries the developer tier "Verified", a label that the marketplace gives to plugins from developers whose identity Anthropic has verified.

*What does it connect to?* The other included item, Pagespool for SiteOne Crawler, makes a connection to `api.pagespool.com`.

*Which categories does it belong to?* The marketplace places Website SEO Audit in Marketing and in Websites.